**Q: Was Bun's Zig-to-Rust rewrite the only large AI migration done at Anthropic, or were there others?**

There were others. Anthropic's article on code migrations with Claude Code, dated July 16, 2026, reports that individual developers at the company had migrated 10 code packages in the preceding month. Those packages consisted of tens to hundreds of thousands of lines of code. The developers did the work with Claude Fable 5, Claude Opus 4.8, and dynamic workflows. The article covers two examples in detail: Jarred Sumner's port of Bun from Zig to Rust, and Mike Krieger's port of a Python codebase to TypeScript.